**Q: On a Claude Code self-hosted runner, can I stop commands in the Bash sandbox from getting the real session token?**

Yes, unless the runner is on Windows. Claude Code 2.1.353 (December 18, 2026) added this flag for the self-hosted runner:

```text
--hide-token-from-sandbox
```

With the flag set, commands that run in the Bash sandbox are given a stand-in for the session token instead of the token itself. The flag isn't available on Windows. Its stated scope is commands in the Bash sandbox, so read it as a setting for those commands, and check that the runner is on version 2.1.353 or later before you add it.